**Q: The escalation question in product-legal's setup requires me to name a specific person above me, doesn't it?**

No. The `cold-start-interview` skill in the product-legal plugin (Anthropic's anthropics/claude-for-legal repository) accepts a name, a role such as the general counsel, your boss or the head of product counsel, or the answer "I decide myself." The question asks who signs off when a review finds a launch risk above your policy calibration, a marketing claim that needs scrutiny, a novel issue you haven't seen before, or a decision above your authority. Your answer tells `/launch-review`, `/is-this-a-problem` and `/marketing-claims-review` when to say "you can handle this" versus "loop in [X]."